**Workshop outline: ninety minutes on adopting Claude Fable 5.2 and Claude Mythos 5.2**

*Audience:* developers who maintain prompts and harnesses (the code that runs an agent around the model) on the Claude API.

**Part 1. Telling the generations apart.** Participants open two announcement pages side by side. Claude Fable 5.2 and Claude Mythos 5.2 share `https://platform.claude.com/docs/en/models/fable-5-2/whats-new-fable-5-2.md`, which gives their capabilities, API changes and availability. Claude Fable 5 and Claude Mythos 5 share `https://platform.claude.com/docs/en/about-claude/models/introducing-claude-fable-5.md`, which gives capabilities, API changes and availability stages. The exercise is to note which API changes belong to which generation.

**Part 2. Finding the right migration guide.** The page at `https://platform.claude.com/docs/en/about-claude/models/migration-guide.md` lists the per-model guides. Each participant names a target model and picks that model's guide from the list.

**Part 3. Reworking prompts.** The text for this part is "Prompting Claude Fable 5.2", which applies to Claude Mythos 5.2 as well: `https://platform.claude.com/docs/en/build-with-claude/prompt-engineering/prompting-claude-fable-5-2.md`. Pairs divide its topics among themselves:

- effort and early stopping
- approvals and code ownership
- progress updates and subagents
- built-up caution, and instructions and harnesses written for earlier models
- reports and refusals

**Part 4. Sequencing the edits.** The prompting guide contains prompt text in addition to advice, and it states the order in which the advice should be applied. Each pair reports its proposed edits, and the group arranges them in the guide's order before anyone changes a production prompt.